**Use the internet while making files and Allow plugin-listed web requests**

**Use the internet while making files** and **Allow plugin-listed web requests** are two settings in **Settings > Capabilities** on Pro, Max, and Ultra plans. Both should be on when Claude Science (beta) needs to reach a website or database. The first is called **Allow network egress** in some accounts. In the same place, check that no new plugin site is waiting for you to allow it. If you see a notice about new resources, allow the new sites.